**Q: One of my colleagues keeps downloading Claude skills from the internet and adding them to our workspace. Does anything check those files before they run?**

On Enterprise plans, Claude has a security feature for this called skill and plugin scanning. When someone uploads or edits a third-party skill or plugin, Claude automatically checks it for malicious content before it can run in your organization. The concern behind it is that a skill or plugin from outside your organization may look helpful while being built to quietly misuse the access it's given. The check happens at upload or edit time, and it applies only when scanning is turned on for your organization. Organizations using CMEK, ZDR, or HIPAA configurations don't get the scan.